Neither List API Keys nor Retrieve API Key, both part of the Claude Platform Admin API, hands out a Developer API key that can be sent with a request. What they return of the secret is a partly hidden hint. A usable key comes from the Claude Console: open the API keys page at `platform.claude.com/keys/api-keys` and create one there. A Developer API key is the secret that accompanies each call to Claude.